# Code review: a Ruby helper that saves files generated by Claude

A pull request adds a helper that retrieves a file that Claude generated, using the Claude Files API through the Anthropic Ruby SDK. The author describes the plan this way: send the `files-api-2025-04-14` header as an older service in the repository does, download the file, and save it locally under whatever name the file already carries.

**Comment 1: drop the header.** `files-api-2025-04-14` belongs to the beta period of the Files API. The API is out of beta now, and Ruby code reaches it through `client.files` without any beta header. The older service can be migrated the same way instead of serving as the model for new code.

**Comment 2: pick the destination yourself.** The helper should not take its local path from the file's own name. Have the caller decide where the output goes and pass that in as `path`.

**Comment 3: write the download in binary mode.** Call `client.files.download` with the file's identifier, call `read` on the result, and pass the data to `File.binwrite`.

**Revised helper:**

```ruby
def save_generated_file(client, file_id, path)
  File.binwrite(path, client.files.download(file_id).read)
end

save_generated_file(client, file_id, "output/result.bin")
```

In the revision, `file_id` identifies the file that Claude produced, and `"output/result.bin"` is a location chosen by the application. The request goes through `client.files` and carries no beta header.